Devon, a new business development rep, has a first call on Wednesday with three people from a manufacturer he knows nothing about. He needs background on the company and on the individuals who will be in the meeting.

Both kinds of background are covered by the weekly-brief command in the Common Room plugin, a partner-built plugin in Anthropic's knowledge-work-plugins repository. Its third step tells Claude:

```
For each external meeting, run account research and contact research on attendees in parallel.
```

Account research concerns the company, and contact research concerns the people attending. Claude is told to run the two in parallel rather than one after the other, and to do so for every external meeting in the date range. For Devon's Wednesday call, that means research on the manufacturer and on its three attendees, which then feeds into his weekly briefing.